**Why does bundling an interrupt with my message return 400?**

*To save a round trip I send `user.interrupt` and `user.message` together in one request. In my Claude Managed Agents session with async tools (beta), that sometimes gets a 400. What's the rule?*

Check the session's state when it fails. While the session is at `requires_action`, the API can reject a `user.message` event with status 400 if the same request also carries a `user.interrupt` event or a `user.define_outcome` event.

The fix depends on the companion event. For `user.interrupt`, give the interrupt a request of its own, separate from the message. For `user.define_outcome`, change the order: answer the calls first, and define the outcome afterward.